In a shipping port's operations tool, one service login for Claude in Slack has seemingly split into two records: an old one that went quiet and a new one with no history. It happened after an administrator replaced the secret.

The login is a credential in a Claude Tag Bundle, and the tool tracks it by one field. In the Activity Feed, `ccr_agent_proxy_credential_created`, `ccr_agent_proxy_credential_updated` and `ccr_agent_proxy_credential_deleted` each hold the credential's `id` in `credential_id`.

`ccr_agent_proxy_credential_rotated`, recorded when a secret is replaced outside the Claude Tag API, holds two IDs. Its `credential_id` is the `id` after the change, and its `previous_credential_id` is the `id` before it. On this event, the tool finds the record stored under `previous_credential_id` and continues it under `credential_id`. The Claude Tag API is in beta and open only to Claude Enterprise organizations.